If a collector was entered in the admin console's Data and privacy settings and no data shows up from the Claude Code terminal CLI or the Claude Desktop app's Code tab, that is expected. Neither one exports to a collector configured in that place. The form found there under **Monitoring** is the OpenTelemetry form for Cowork, and its scope is limited to Cowork sessions.